**The per-session image for memory-enabled sessions**

The per-session image is the container image launched once per work item in the sandbox-per-session pattern of self-hosted Claude Managed Agents. If sessions attach memory stores, it is built around the SDK worker instead of `ant beta:worker run`, because the `ant` CLI worker doesn't mount stores. Its entrypoint constructs the worker and services the claimed item, as in Python:

```python
async with AsyncAnthropic() as client:
    await EnvironmentWorker(client, workdir="/workspace").handle_item()
```

A production entrypoint also wires SIGTERM and SIGINT to cancellation. Polling remains on the host, through `ant beta:worker poll --on-work` or the SDK poller.